**Getting the two IDs that a GitHub federation rule needs**

A rule for GitHub Actions workload identity federation points at a service account ID and an issuer ID, so a setup script must obtain both first. With an `org:admin` OAuth token in `ANTHROPIC_AUTH_TOKEN`, the Anthropic Python SDK returns them from two Admin API calls: `client.beta.organization.service_accounts.create` and `client.beta.organization.federation.issuers.create`. Leave `ANTHROPIC_API_KEY` unset for this job, because the SDK uses the API key when both variables are set, and these endpoints reject API keys.

```python
org = client.beta.organization
issuer = org.federation.issuers.create(
    name="github-actions",
    issuer_url="https://token.actions.githubusercontent.com",
    jwks={"type": "discovery"},
)
sa = org.service_accounts.create(name="inference-worker", organization_role="developer")
print(issuer.id, sa.id)
```